**Egress substitution and its one leak path**

Egress substitution is how Claude Managed Agents applies an `environment_variable` vault credential. Inside the sandbox, the variable contains an opaque placeholder. When a request leaves the sandbox for one of the credential's allowed hosts, the placeholder is replaced with the real secret; requests to other hosts get no replacement. The protection covers the outbound direction only. Responses arrive in the sandbox unredacted, so an endpoint that echoes request headers can send the secret back. Allow only hosts that you trust.